**Keeping add-in logins to the company's organization**

Rafael, a security engineer at a manufacturer, has been emailing reminders that ask staff not to use their own Claude subscriptions in Excel and Outlook. He wants a technical control instead.

Tenant restrictions block personal plans and unapproved organizations from the Claude for Microsoft 365 add-in. They work from an allowed list, which must include the ID of the organization managed in the Enterprise Admin Console. Rafael finds that ID on the Connection page, as the "Value" under "Desktop sign-in".

The control has limits that he should plan around. Tenant restrictions need a proxy with TLS inspection, and they cover only traffic through that proxy. A member can still authorize the sign-in from a device or network that doesn't use the proxy, such as a phone or a home network.